**Q: My app gets progress updates from one Claude model, so I pointed the same code at a different model and saw none. Did I break something?**

A: Possibly not. Progress updates, which belong to Claude's thinking feature on the Claude API, aren't written by every Claude model. The model you call determines whether a response can include them, so identical request code may get them from one model and not from another. Before you debug your client, look up the new model in Anthropic's progress updates reference, which lists the models that write them. If the model isn't among those, the missing updates are expected. If your app can be pointed at more than one model, make sure it still works when a response contains no progress updates.